Organization owners and the primary owner split the setup work for Claude Enterprise project tags (beta), the labels that classify usage and cost on claude.ai projects. The organization must first have access to project tags. An organization owner creates the tag key, meaning the category to report on, at https://claude.ai/admin-settings/tags under **Organization settings**. The primary owner creates the Enterprise Admin API key in claude.ai, and must do so in the organization that holds the projects.